**`ENOENT`, `ENOEXEC`, `EUNKNOWN` and `EPERM` during an npm reinstall**

`ENOENT` and `ENOEXEC`, and on Windows `EUNKNOWN` and `EPERM`, can each take the place of `EACCES` when a Claude Code background session fails to start while npm is reinstalling the Claude Code binary. In that window they all reflect the reinstall. One exception applies: an `EUNKNOWN` that persists across retries has a different cause, usually a Windows software restriction policy such as Group Policy or AppLocker.